A frontend developer asks for a chart of successful and failed deploys to embed in an internal page, and hopes it will match the site without spelling out every hex code. The graphing skill in the claude-tag-data-viz plugin (anthropics/claude-tag-plugins) tells Claude to infer colors from context. Claude checks the conversation and its memory for design indicators such as a tailwind config, CSS variables, or brand guidelines. It also considers what the data means: red or amber for errors, green for success. The destination's background goes to chartkit's `theme(bg=...)`, and brand colors go to `palette(base=...)` or directly into the plot. Claude falls back to the default colors only when nothing can be inferred.